**After a Claude Managed Agents session finishes its task, does the conversation history just disappear on its own? I've got a pile of test runs and I'm wondering whether they're still around.**

Unless you've deleted them, the transcripts of those test runs still exist. A session in Claude Managed Agents (beta), the context in which Claude works and uses its tools, is a stateful resource, and its transcript persists until you delete it. Finishing a task doesn't clear it, so removal is a step you take yourself. On a related point, Managed Agents isn't eligible for zero data retention (ZDR), apart from self-hosted Managed Agents under Legacy ZDR.